**Tool-use events as the signal to act**

`agent.tool_use`, `agent.mcp_tool_use` and `agent.custom_tool_use` are the tool-use events in a Claude Managed Agents session (beta). When one comes from a thread of a dynamic workflow run and needs your client, act on it as it arrives. Waiting for a `requires_action` idle is unreliable here. While the run's other threads are working, the session stays `running` and sends no `session.status_idle`, so a call can be waiting on your client with no idle event to announce it.